**What counts as an edit under preserved thinking**

Preserved thinking on the Claude API lets a conversation carry its reasoning forward by replaying signed `thinking` blocks. Two checks govern a replayed block. The model check asks whether the model now reading it can read blocks from its producer, and the prefix check asks whether the conversation before it is unchanged. Three events illustrate how differently these checks classify things.

A change of model is not an edit. When a fallback, downgrade or cheaper route lands on a model unable to read the earlier thinking, the model check yields `model_binding_mismatch`, which has neither a `pattern` nor a header. The unreadable blocks are dropped rather than rejected. Since the history is sound, the remedy lies in routing policy. Each model receives identical `messages`, except that `role: "system"` messages are left out for a model that rejects them. The developer then either keeps the conversation on the producing model or lets the older model's turns proceed without the newer reasoning.

Removing thinking at the moment of a switch is an edit. A developer may reason that the new model cannot use those blocks and filter them out, but the filter alters the replayed chain and can produce `predecessor_missing`, the break reported when a thinking block has gone missing from that chain. The rule is never to strip thinking on a switch.

A shifting MCP tool list is an edit for some models only. If the MCP connector presents different tools between requests, Claude Fable 5.2 thinking blocks treat that as an edit, whereas Claude Fable 5.1 and Claude Opus 5.5 blocks do not. For any model with preserved thinking, the practice is to test the integration or, where supported, pin the MCP server's list.